At least twelve months is how long one deprecated Model Context Protocol (MCP) feature is guaranteed to stay in the specification. That feature lets a server request LLM output by way of the client, and SEP-2577 marked it deprecated starting with protocol version 2026-07-28. Its name is sampling, its method is `sampling/createMessage`, and the notice appears on `CreateMessageRequest` as well as on `CreateMessageRequestParams`. Developers of MCP servers and clients will still find both types defined in the 2026-07-28 schema.